One configuration covers nearly the whole Anthropic CLI on Claude Platform on AWS. Given the platform's settings (a region and a workspace ID in the standard setup), `ant` sends its commands to the AWS gateway, whether you are running `ant models list` or syncing agents and environments with `ant apply`. The minimum version is 1.42.0, with a higher minimum for `ant apply`. A single command stays outside this behavior because it never reads the AWS settings, and that command is `ant beta:worker`.